The client-report skill in Anthropic's anthropics/financial-services repository defines a report structure of nine parts. A cover page with client name, period and firm logo comes first. It is followed by an executive summary (1 page), performance summary (1-2 pages), allocation overview with charts (1 page), holdings detail (1-2 pages), market commentary (1 page), activity summary (1 page), planning notes (1 page), and disclosures and disclaimers (1 page).